A developer with many requests that each need Claude to read a webpage or PDF can submit them as a batch and keep the fetching ability. The fetch calls themselves are priced no differently from those in a regular Messages API request. The setup is to include the `web_fetch` tool in requests sent through Claude Platform's Message Batches API.